**`ListenerContext` in the email agent demo's UI state proposal**

`ListenerContext` is the TypeScript context type for listeners in the Claude Agent SDK email agent demo. The undated UI state proposal retains its nine existing members and adds only `uiState`, which reads and writes persistent UI state. Five email operations take just `emailId`, while the two label operations also take `label`.

```typescript
interface ListenerContext {
  archiveEmail: (emailId: string) => Promise<void>;
  starEmail: (emailId: string) => Promise<void>;
  unstarEmail: (emailId: string) => Promise<void>;
  markAsRead: (emailId: string) => Promise<void>;
  markAsUnread: (emailId: string) => Promise<void>;
  addLabel: (emailId: string, label: string) => Promise<void>;
  removeLabel: (emailId: string, label: string) => Promise<void>;
  callAgent: (options: AgentOptions) => Promise<StructuredOutput>;
  notify: (message: string) => void;

  // NEW
  uiState: {
    get<T>(stateId: string): Promise<T | null>;
    set<T>(stateId: string, data: T): Promise<void>;
  };
}
```